A technical writer keeps flowcharts for a product manual. Before adding a diagram plugin to Claude, he wants to know whether it only shows pictures or also offers something for saving, changing and fixing them.

The tool list of the Mermaid Chart plugin for Claude is the place to look. Its marketplace listing names seven tools:

- `display_mermaid`
- `list_personal_diagrams`
- `save_diagram`
- `update_diagram`
- `repair_diagram`
- `sign_in`
- `get_diagram_by_url`

The listing gives these names without individual descriptions, so the writer has the names themselves to go on. Beside `display_mermaid`, he finds `save_diagram`, `update_diagram` and `repair_diagram`, which match the three jobs he asked about. The remaining three are `list_personal_diagrams`, `get_diagram_by_url` and `sign_in`. The plugin as a whole, its listing says, validates Mermaid syntax, renders diagrams as high-quality SVG, and shows them in an interactive UI.